`description` is an optional body parameter of the Claude API's beta Update Federation Rule endpoint, accepting a string of up to 2000 characters or `null`. A string replaces the federation rule's description. Omitting the parameter leaves the description unchanged. Sending `null` clears it, and the field is then stored as an empty string.

```json
{"description": null}
```